**Is there any working code I can read for MCP's Client ID Metadata Documents?**

Yes. SEP-991, the Model Context Protocol proposal created 2025-07-07 for using HTTPS URLs as OAuth client IDs, points to a prototype in pull request #839 of the `modelcontextprotocol/typescript-sdk` repository, at https://github.com/modelcontextprotocol/typescript-sdk/pull/839. It demonstrates four things: hosting the metadata document on the client side, fetching and validating it on the server side, integrating with existing MCP OAuth flows, and handling errors with fallback behavior. It is a prototype, so rely on the current MCP specification for authoritative requirements.